**Tool use in the Anthropic TypeScript SDK: beta and general availability**

Tool use first appeared in the Anthropic TypeScript SDK (anthropic-sdk-typescript) as a beta in version 0.20.0, released on 2024-04-04. Version 0.22.0, dated 2024-05-30, made it generally available and available on third-party platforms. That release added tools support for Bedrock, for Vertex and for streaming, and it introduced stream event type aliases whose names begin with the `Raw` prefix.